**Q: I'm new to the Anthropic TypeScript SDK. Which method sends a message, and is there a separate one for streaming?**

Both are on `client.messages`, where `client` is your Anthropic client. To send a request and get a `Message` back, call `client.messages.create` with one object of request parameters. It issues POST /v1/messages. For streaming, the TypeScript SDK has its own method, `client.messages.stream`, which takes a request body plus an optional options argument and returns a `MessageStream` instead of a `Message`.

```
client.messages.create({ ...params }) -> Message    // POST /v1/messages
client.messages.stream(body, options?) -> MessageStream
```

Choose by the return type you want to work with: `create` for a `Message`, `stream` for a `MessageStream`.